A platform engineer at a car-parts retailer must replace the sample server API key before upgrading self-hosted Claude Managed Agents from 0.17.0 or earlier on Kubernetes. Her habit is to delete a Secret and recreate it with the new value, which would be harmful here.

The key is stored as `CMA_SERVER__API_KEY` in the `cma-server-keys` Secret, called `cma-onprem-server` where objects still have the earlier names. The encryption key lives in that same Secret, so she edits only the one value.

With clients and her own workers stopped and the idle wait over, she sets the new key and saves the server logs. Next she scales the server's Deployment to zero, waits until its pods have gone, and scales it up again. Finally she hands the key to the clients and restarts them along with her workers.